**Briefing: Claude Web Search for Sales and Finance Teams**

**Subject.** Web search lets Anthropic's model Claude search the internet while it answers. It was introduced in March 2025 for conversations with Claude 3.7 Sonnet.

**Availability.** Anthropic stated in an update dated May 27, 2025 that web search was available globally on all Claude plans. As of that date, access was no longer limited to paid plans or to the United States.

**Anthropic's rationale.** The company says that searching the web gives Claude access to the latest events and information, and that this raises accuracy on tasks that benefit from the most recent data. Two of the use cases in its March 2025 announcement concern business teams.

**Sales teams.** Anthropic said that sales teams can have Claude analyze industry trends in order to learn the key initiatives and pain points of their prospects. That knowledge supports informed conversations with prospects, which Anthropic said can transform account planning and drive higher win rates.

**Financial analysts.** For analysts, Anthropic named three things to assess with web search: current market data, earnings reports and industry trends. It gave two purposes for the assessment, which are making better investment decisions and informing the assumptions in financial models.

**Status of these claims.** Higher win rates and better investment decisions are outcomes that Anthropic said users can pursue with the feature, presented under the heading of popular ways to use Claude with web search.